GitHub access in Claude Managed Agents (beta) works with these model IDs, grouped by family:

- Fable: `claude-fable-5-2`, `claude-fable-5-1`, `claude-fable-5`
- Mythos: `claude-mythos-5-2`, `claude-mythos-5-1`, `claude-mythos-5`, `claude-mythos-preview`
- Opus: `claude-opus-5-6`, `claude-opus-5-5`, `claude-opus-5`, `claude-opus-4-8`, `claude-opus-4-7`, `claude-opus-4-6`, `claude-opus-4-5-20251101`
- Sonnet: `claude-sonnet-5-6`, `claude-sonnet-5-5`, `claude-sonnet-5`, `claude-sonnet-4-6`
- Haiku: `claude-haiku-5-5`, `claude-haiku-4-5-20251001`

The ID is set in the `model` parameter when the agent is created.